A football scouting service prepares reports that cover four players one day and a whole league the next. Its developer has been counting the players in application code and branching to a different code path for large requests.

With Claude Managed Agents (beta), the lead agent decides when to delegate, and its `system` prompt can choose the mechanism by volume. A few independent, reading-heavy questions go to spawned threads of a worker named "Web researcher", one self-contained task each, several in parallel. When the questions outnumber what a few spawns can cover, the lead starts a workflow run, the mechanism for work with many pieces. For a lead on `claude-opus-5-6` in the Python SDK, the prompt includes:

```python
system="Plan the work. Delegate each independent, reading-heavy question to Web researcher, one self-contained task per spawn, several in parallel. When there are more questions than a few spawns can cover, start a workflow run that gives each to Web researcher."
```

List the worker's ID under both `subagents` and `workflows` in the lead's `multiagent` block.